**Discovery at a different address, behind a company certificate authority**

At Kwame's insurance software company, tokens name one URL as their issuer, while the OIDC discovery document is served from another host. The key endpoint's TLS certificate is signed by the company's own certificate authority (CA).

Both quirks are handled by the `discovery` shape of the `jwks` field on a Claude API federation issuer, the record of an identity provider trusted for workload identity federation. `discovery_base` is optional and is set when the discovery URL differs from `issuer_url`. `ca_cert_pem` is also optional and holds a custom CA in PEM format, at most 8192 characters, used for TLS verification of the JWKS (signing key set) fetch.

Kwame sends this body to `POST /v1/organizations/federation_issuers` with an `org:admin` OAuth access token:

```json
{
  "issuer_url": "https://id.example.com",
  "name": "corp-idp",
  "jwks": {
    "type": "discovery",
    "discovery_base": "https://oidc.example.com",
    "ca_cert_pem": "<PEM-encoded CA certificate>"
  }
}
```